**Getting Claude API calls to appear in our traces**

*I maintain a Node.js backend that uses `@anthropic-ai/sdk`. I assumed I'd have to wrap each `client.messages.create()` call by hand to create a span for it. Is there anything built in?*

There is. The Anthropic TypeScript SDK supports OpenTelemetry tracing, and it emits one span, the trace record of a single operation, for each request that it sends. The condition is that your application registers an OpenTelemetry tracer provider. Once that provider is registered, the SDK produces the request spans itself, so hand-written wrappers aren't needed to get them.

You can then send those spans on to your observability platform. Anthropic's guide "Set up OpenTelemetry with the Anthropic SDK" explains that setup.